Under Access Transparency, a covered surface is one where human access to content by Anthropic personnel generates `anthropic_access` events on the Compliance API Activity Feed. The Claude API at `api.anthropic.com` is covered for prompts, completions and data directly embedded in API inputs. Claude Code is covered when it uses an API key, because its traffic counts as Claude API traffic. Two APIs on the same host are excluded: the Message Batches API and the Files API are not covered, matching how zero data retention (ZDR) treats them.